**Q: Why not simply `docker stop` the old tunnel client once the new one is up? Docker Compose, Claude Enterprise MCP tunnel, connect token switch.**

A: The old client should go only after the new one has authenticated. This command enforces that, in the shell where `OLD` and `NEW` hold the old and new clients' containers:

```bash
sleep 5; docker logs "${NEW:?}" 2>&1 | grep "at capacity" ||
  { docker logs "$NEW" 2>&1 | grep "relay authenticated" && docker stop "$OLD" && docker rm "$OLD"; }
```

It stops and removes the old client only when the new client's logs contain `relay authenticated` and not `at capacity`. Read the output as follows:

- `relay authenticated`: continue.
- Nothing: run it again.
- Nothing a second time, or `at capacity`: remove the second tunnel client.